**Where in my Python desktop driver do the scaling calls belong? I don't want to miss a field.**

In a subclass of the Anthropic SDK's beta `BetaAbstractComputerToolset20260801` whose screenshots differ in size from the display, convert each `coordinate` and `start_coordinate` to display pixels before acting. Scale a `zoom` `region` by the same factor. Apply the reverse conversion to the position that `cursor_position` reports. A click or scroll that has no `coordinate` acts at the cursor, so skip conversion there.

```python
from anthropic.tools import ToolError

SCREENSHOT_SIZE = (1280, 720)
DISPLAY_SIZE = (2560, 1440)

def to_display(coordinate: list[int]) -> tuple[int, int]:
    x, y = coordinate
    width, height = SCREENSHOT_SIZE
    if not (0 <= x < width and 0 <= y < height):
        raise ToolError(f"[{x}, {y}] is outside the {width}x{height} screenshot")
    return x * DISPLAY_SIZE[0] // width, y * DISPLAY_SIZE[1] // height

def to_screenshot(x: int, y: int) -> tuple[int, int]:
    width, height = DISPLAY_SIZE
    return x * SCREENSHOT_SIZE[0] // width, y * SCREENSHOT_SIZE[1] // height
```

The TypeScript equivalent uses `Math.floor`.